**Primary is Claude Opus 5.5 with a schema. Want Claude Opus 5.6 as the backup. Which fallback setting?**

List it by name. With server-side fallback on the Claude API, a request that carries a structured outputs schema and targets a Claude 5.5 or earlier model can reach a model later than Claude 5.5 only through a `fallbacks` entry that names the later model. In your setup, that means an entry naming `claude-opus-5-6`.

The shorthand `fallbacks: "default"` is not enough, because it doesn't move a schema request from these models to a later one. Check the schema before adding the entry, too. Claude Opus 5.5 accepts most keywords that aren't part of JSON Schema, such as OpenAPI's `nullable`, while later models return an error for them.